`message_start`, the opening event of a Claude API stream, names the fallback model when the requested model refuses before producing any output. This holds under server-side fallback, the beta that retries refused requests on another model. In that case the first event is held until the fallback attempt starts. After `message_start`, the stream delivers the `fallback` block, which records the handover, and then the answer itself.